**Adding a row or sub-page in Notion, then editing it**

A new database row and a new sub-page come from the same Notion API call, and the `parent` value decides which one results: `data_source_id` for a row, `page_id` for a sub-page. Up to 100 blocks can go in `children`. That call is `POST /pages`, with body `{parent, properties, children?, icon?, cover?}`. Changing a single property afterwards does not require resending the rest, because omitted properties stay unchanged under `PATCH /pages/{id}`, whose body is `{properties?, archived?, icon?, cover?}`. Both endpoints appear in the notion-api skill's reference, part of the notion plugin in anthropics/claude-tag-plugins.